**Search when Claude Desktop can't see the upstream provider**

Behind the Claude apps gateway, the upstream that the gateway routes to is invisible to Claude Desktop on third-party (3P). If even one model goes to Amazon Bedrock, which has no native Web Search, the administrator has a decision to make. Keeping search means setting up Claude Desktop's built-in web search through `managedMcpServers`. Going without it means editing the gateway's Claude Desktop overlay so that `disabledBuiltinTools` includes `"WebSearch"`.